**Revoking tokens when dropping a remote MCP server**

Deleting stored credentials and revoking them at their issuer are separate steps in Claude Code. Removing a remote MCP (Model Context Protocol) server clears the OAuth tokens and client registration that Claude Code kept for it, yet the issuing authorization server is never asked to revoke the tokens. If you want them revoked, and that authorization server supports revocation, log out before removing. The shell command is `claude mcp logout`:

```bash
claude mcp logout <name>
claude mcp remove <name>
```